**Claude Models on Google Cloud (Google managed): adaptive thinking support**

Claude Models on Google Cloud (Google managed) offers adaptive thinking through the Messages API. Adaptive thinking is the mode in which Claude determines for each request whether to think and for how long. These models support it on this platform:

- Claude Fable 5.2, 5.1 and 5
- Claude Mythos 5.2, 5.1 and 5
- Claude Opus 5.6, 5.5, 5, 4.8, 4.7 and 4.6
- Claude Sonnet 5.6, 5.5, 5 and 4.6
- Claude Haiku 5.5